Several organizations can stop accepting your billed requests at almost the same moment if one person approved all of their connections and you then delete that person as a tester. With Linked billing on Claude Platform (beta), removing a test user ends each connection they approved, which during a live app's change review may include a customer organization's. New requests billing those organizations typically cease in roughly 10 seconds, and the refusal is `user_profile_billing_not_authorized`.